**Q: If Claude can't find any old quotes for a customer, I assume it just handles them as a brand-new account?**

It is told specifically not to. Under the quote-build skill in the Claude for Manufacturing plugin, when no prior quotes are available for a customer, Claude is to state that there is no precedent for that customer. The skill's instruction is to "State it rather than reading absence as a new relationship". An empty search result is reported as a gap in the quote history and is not taken as evidence that the plant has never dealt with this buyer. Where it is connected, the skill reads prior quotes from Microsoft 365.